The `comments` skill in Anthropic's regulatory-legal plugin (claude-for-legal repository) contains a warning for users whose role is Non-lawyer: "Submitting a comment or response to a regulator has legal consequences." It gives three reasons. The submission is a public statement of the company's position. It goes on the record in the rulemaking or enforcement matter. And positions taken in it bind the company and can be used against it in subsequent proceedings.